`${VAR:-default}` in Claude Code's `.mcp.json` falls back to `default` only when the environment variable is unset. A variable set to an empty string counts as set, so the reference expands to that empty string. Take an MCP server whose `url` is `${API_BASE_URL:-https://api.example.com}/mcp`: with `API_BASE_URL` set to an empty string, the URL becomes `/mcp`, and `claude mcp list` reports `'url' is not a valid URL`. Unset the variable to get `https://api.example.com` as the base.